**Eight places where working Claude Opus 5.5 code may stop working**

An integration that runs cleanly today can fail after an upgrade if it depends on its data retention setup, rewrites past turns, parses structured outputs, or puts keywords from outside JSON Schema in its schemas. The same goes for computer use on Amazon Bedrock without the toolset, certain MCP server names, fast mode, and extended batch output. Together, these areas make up the eight breaking changes between Claude Opus 5.5 and Claude Opus 5.6. The retention item, a 30-day requirement, exempts eligible organizations, and the structured outputs item concerns a stop reason for uncommon schema mismatches.